A search through the Go code of a pottery studio's class assistant turns up a dated string, `files-api-2025-04-14`, sent with every document upload to Claude. The new maintainer has also noticed that responses include an end time for some glaze guides and omit it for others.

The string is the old beta header for the Files API on Claude Platform, and it explains the uneven responses: requests that send `files-api-2025-04-14` get a file's expiry time back only when an expiry was set on that file.

The Files API is now out of beta, so this older code can be migrated. Use Claude API Go SDK 1.65.0 or later, call `client.Files` (for example `client.Files.Upload` with `anthropic.FileUploadParams`), and send no beta header. On that path, the returned `ExpiresAt` field holds the zero `time.Time` for a file with no expiry.